The appeal form at claude.ai lets a user contest a Claude account suspension or termination that they believe was wrong. To use it, the person goes to claude.ai, logs in with the banned account itself, and fills out the form. Access requires being logged in, so a visitor who is signed out cannot reach the appeal form. Anthropic's Safeguards team can then look further into why the account was disabled.